A company offering its customers zero data retention (ZDR) on Claude through Amazon Bedrock may have some work done already. Having accepted the terms version displayed in Anthropic's Verification Portal, it skips acceptance. Opt-in is skipped for AWS accounts that have ZDR, which the Anthropic account team can identify. For these, the company checks customer eligibility, shifts all other traffic to a non-ZDR account, and continues at **Check the models and set the retention mode**. A portal link alone saves nothing: accounts without ZDR begin at **Request access in AWS**.